**Writing the README for our Python repo that calls Claude Platform on AWS. What setup steps should I list so new hires don't get stuck, and what does the client handle for them?**

Put the virtual environment first. On macOS with Homebrew Python, or in other externally managed environments, `pip install` can fail with a PEP 668 `externally-managed-environment` error.

```bash
python3 -m venv .venv && source .venv/bin/activate
pip install -U "anthropic[aws]"
```

That install provides `AnthropicAWS`, the Python client for Claude Platform on AWS. It takes care of three things: signing requests with SigV4 (AWS Signature Version 4), constructing the base URL from the region, and sending the `anthropic-workspace-id` header that identifies the target workspace. Mention in the README that this client is in beta.